A litigation partner hoped she could ask Claude, through Paxton, to pull a draft motion from her case folder, fix a citation in it and save the new version. Paxton Legal Research, the connector in the Claude marketplace, does not do that. Paxton describes it as read-only. It searches legal sources, not the user's private matter files, and it cannot edit or upload documents. Her draft motion was outside its reach on both counts: it would not find the file, and it could not change or upload one. What it could do was search U.S. statutes, regulations, rules, case law and indexed EEOC and NLRB decisions, and retrieve full source text. She used it to find and read the authority, then corrected the motion in her own document.